**How to rotate the self-hosted Agent Proxy key on a Linux VM**

This procedure covers a planned replacement of the key that Claude Code's self-hosted Agent Proxy uses. A key that may have leaked needs the leaked-key response, which revokes first. In a planned rotation, the old key stays valid until the new one is in place and has passed a check. The commands assume the account `agent-proxy`, so substitute the account and path from your proxy's systemd unit.

1. **Prepare.** Get the key-writing command or script ready before issuing anything, and confirm where it writes. On a VM, the new key goes into the existing key file.

2. **Save the key.** Start the script in your own terminal, then issue the key and paste it at the prompt. The script prints `Saved`.

```bash
sudo -u agent-proxy bash /usr/local/sbin/save-agent-proxy-key
```

If the old key was already wrong, expired, or revoked, restart the proxy now.

3. **Verify with `doctor`,** the proxy's health-check command:

```bash
sudo -u agent-proxy -H /var/lib/agent-proxy/.local/bin/claude self-hosted-agent-proxy doctor --key-file /etc/agent-proxy/agent-proxy-key
```

Continue only when the `API:` line ends in `answered and took the agent proxy key`.

4. **Revoke the old key** in **Organization settings > Cloud environments** (claude.ai/admin-settings/cloud-environments). The proxy then normally moves to the new key with no restart.

5. **Confirm readiness** on the proxy's machine:

```bash
curl -s -o /dev/null -w '%{http_code}\n' http://127.0.0.1:8081/readyz
```

A brief 503 is possible during the switch. The answer should settle on `200`.